# Decision guide: which way to turn off Claude Approvals

Claude Approvals, the GitHub pull request check that reports who still has to approve, has three off scopes: a single repository, a GitHub organization, and the whole Claude organization. Your scope and your role decide the method. Before you use any of them, turn on GitHub's dismissal of stale approvals where approvals are required, and stop requiring the **Claude Approvals** check. Afterward, dismiss Claude's approving reviews on open pull requests.

**You want one repository off, and no Owner or Claude Ship admin is involved.** Delete every policy file from the repository's default branch. A policy file, such as `.claude/approvals.yml` in the root, sets who has to approve. If you have an organization policy, deletion is only half the job: in that policy's config repository, also add `"!org:<repository>/**"` to the `paths` of each of its rules.

**You want a GitHub organization off, or a repository whose Edit dialog shows Claude Approvals.** Go to **Organization settings > Claude Ship** (claude.ai/admin-settings/claude-ship), click **Edit** on the row for that organization or repository, and turn off **Claude Approvals**. You need an Owner role or the Claude Ship Admin permission.

**You want Approvals off across your Claude organization.** With an Owner role or the Claude Ship Admin permission, open the same Claude Ship page and click **Block globally** in the **Approve** row. This choice persists: a policy file that merges later doesn't bring Approvals back. To turn it on again, click **Allow policy files** in that row.